A Linux program that disregards `HTTP_PROXY`, `HTTPS_PROXY` and `ALL_PROXY` ends up with no internet connection when run under Anthropic Sandbox Runtime (srt), since those environment variables are how traffic is currently sent to the proxies. Most applications work with this approach. Intercepting network calls at a lower level, so that bypass becomes more difficult, is described in the srt README as future work, to be done by adding `proxychains` support with `LD_PRELOAD` on Linux.